**OpenTelemetry export in Claude Desktop on 3P**

The OpenTelemetry export of Claude Desktop on third-party (3P) sends its data to the organization's own collector. Anthropic is not the recipient of this export. The exported data identifies the user directly, in contrast to the random device identifier in the `ant-did` file, which holds no name or email address. The key associated with this user attribution is `endUserAttribution`.